During intake, a publisher's lawyer listed things that must stay out of a letter to a printer, some statements that could be read as conceding fault, and a worry about a second, unrelated claim between the companies. She wants those notes honored when drafting starts. The `demand-draft` skill in the litigation-legal plugin of Anthropic's claude-for-legal repository brings them back in the first three items of its pre-draft gate, the checklist that precedes drafting. Item 1, the privilege filter, shows the intake's list and asks her to confirm that none of it will appear in the draft. Item 2, admission risk, asks for each listed risk whether the phrasing is controlled or removed, with a y/n per item. Item 3, accord-and-satisfaction, shows any risk flagged at intake and asks, "Does the demand inadvertently satisfy or accept a separate claim?"